**After a `500` on a customer's refresh I sleep a bit before retrying, to be polite to the server. Good practice here?**

Skip the sleep in this case. With Linked billing on Claude Platform OAuth (beta), a refresh that got a `5xx` other than a `503` refusal (a `503` with a `retry-after` header and top-level `"type": "error"`) might have worked. The same holds when the network dropped after the request went out. Send the refresh token exactly once more, right away. `auth.claude.com` must receive that second request within 30 seconds of replacing the token, and a later arrival ends the connection. You can't see when the replacement happened, so start your clock when you sent the first request and leave time for the second to arrive.